**Q: In keyword search, the words that show up most often count the most, right? So wouldn't "a" and "the" swamp everything?**

With BM25 (Best Match 25), the lexical search algorithm, the weighting goes the other way. Terms that appear less frequently across all documents get higher importance, so a rare term such as "INC-2023-Q4-011" matters far more for relevance than a common word like "a" or "the". The Claude Academy course "Claude with Amazon Bedrock" demonstrates this with the query "a INC-2023-Q4-011". There, "a" has a frequency of 5 and receives low importance, while "INC-2023-Q4-011" has a frequency of 1 and receives high importance.